More than 25 emails listed from folders at once, or any search of email by keyword or date, causes Claude to pause and ask permission when it relies on the Claude for Outlook add-in's own mailbox access. A device with "Always allow mailbox search" turned on skips that question. "At once" has a precise meaning here. The count covers a single piece of code that Claude runs, and a request from the user can involve several such pieces. Claude for Outlook calls this unit a step.